Artifact pinning came to Code in Claude Desktop v1.21459.0 (2026-07-14). An artifact can be pinned from either of two places: the gallery or the artifact viewer. The release also added a gallery filter that narrows the view to your pinned artifacts, so the ones you pinned can be listed on their own.